The Claude Managed Agents (beta) stop procedure is how you halt a session on Claude Models on Google Cloud (Anthropic managed), where revoking Google Cloud access does not stop it:

1. Send `user.interrupt` by itself.
2. For a scheduled agent, pause the deployment, or archive it to end the schedule permanently.
3. Rotate any key that might be exposed, at the service that issued it.
4. With workflow runs open, send a `user.message` asking the agent to stop them, because an interrupt ends no run.
5. Wait until the session is `idle`.
6. Archive the session to keep its history, or delete it.